`group_type` is an optional String argument of the `anthropic_workspace_rate_limits` data source in the Anthropic Terraform provider. It filters the returned rate-limit entries by the type of group they belong to. Six values are available: "batch", "files", "model_group", "skills", "token_count" and "web_search". This example requests the entries for model groups:

```hcl
data "anthropic_workspace_rate_limits" "example" {
  workspace_id = "<workspace ID>"
  group_type   = "model_group"
}
```